For a Windows app used in architecture reviews, product manager Hannah wants every participant shown in high definition and three shared views open together. Her engineer's prototype logs failures numbered 1, 2 and 4.

The Windows Video SDK example in the Zoom plugin for Claude (`anthropics/knowledge-work-plugins`) explains these subscribe fail reasons, which `onVideoCanvasSubscribeFail` reports when a Canvas API request to render video in a window fails. Reason 1, HasSubscribe1080POr720P, means an HD 1080p/720p subscription already exists. Reason 2, HasSubscribeTwo720P, reflects a maximum of two 720p subscriptions. Reason 4, HasSubscribeTwoShare, reflects a maximum of two share subscriptions.

Hannah's plan asks for more than those maximums allow: a third 720p subscription or a third share subscription goes past them. For resolution, the example recommends `ZoomVideoSDKResolution_Auto`, where the SDK chooses.